A developer running a recipe-card scanner wants to know, before uploading to the Claude API, whether a given photo will be shrunk. So far she has been guessing from file size in kilobytes.

The figure to compute is the visual token cost, which counts one token for each 28×28 pixel patch of the image: `⌈width / 28⌉ × ⌈height / 28⌉`. Each division rounds up. In Python:

```python
import math


def count_image_tokens(width: int, height: int) -> int:
    return math.ceil(width / 28) * math.ceil(height / 28)
```

Claude resizes the image when this value exceeds the model's visual token budget. The budget is 1,568 tokens for standard-tier models and 4,784 for high-resolution-tier models. A 1075×1520 image, for instance, costs `39 × 55 = 2145` tokens, which is over the standard budget. She also checks the separate edge limit: 1,568 px on the standard tier and 2,576 px on the high-resolution tier.